**Q: Operator text always belongs in a system-role message, right? I attach unit conventions that way after "Number only" math questions on Claude Sonnet 5.6.**

That case is an exception. On Claude Sonnet 5.6, a mid-conversation `role: "system"` message placed directly after a question that asks only for a calculation's result can make the model skip thinking and get the answer wrong. Move the text into the user message, ahead of the question:

```json
{"role": "user", "content": [
  {"type": "text", "text": "All distances are in kilometers."},
  {"type": "text", "text": "Three legs of 18, 27 and 46. Total distance? Number only."}
]}
```

Claude Sonnet 5.6 does support system-role messages in the Claude API's `messages[]`, with no beta header and subject to platform availability. The warning concerns that one position, right after a result-only calculation question.